**`status` of a joined late result**

The `status` on a joined late result is that of the newest output in it. Joining is needed because, with async tools on the Claude Messages API, a `user` message holds a single result per call. Several late outputs (those sent after the first running result) become one `tool_result` block, with a line break separating pieces of text. The call's first running result is excluded: don't join a late output to it. Here a progress line and a final output are combined:

```json
{
  "type": "tool_result",
  "tool_use_id": "toolu_01",
  "content": "Job 12: 120 of 228 tests done so far.\nJob 12 has finished. FAILED test_login",
  "status": "completed"
}
```